**Q: I leave a few `/loop` jobs running in my terminal. Is there a way in Claude Code to see which one burns the most tokens?**

Yes, with Claude Code v2.1.242 or later and a Pro, Max, Ultra, Team, or Enterprise plan. Run `/usage` and check the Loops part of the plan usage breakdown. It lists the heaviest `/loop` tasks, along with other session-scoped scheduled tasks, that ran recently in terminal sessions. Rows are sorted by total tokens, and the remaining tasks appear as a count rather than individual rows.

For every listed task you see its firing frequency, the number of runs, total tokens, tokens per run, and the time of its most recent run.